**The crew's own fix pull request**

The pull request review crew (`pr-review-crew` in anthropics/claude-quickstarts) can offer its fixes either as suggested changes or as one stacked pull request, which is a pull request into another branch. The stacked offer lives on a branch named `review-crew/pr-N`.

Whether the crew opens that pull request itself depends on a setting in the repository's Actions settings, "Allow GitHub Actions to create and approve pull requests". The setting is off by default. Turning it on is optional, and it has a wider effect than the crew needs, since it also lets any workflow approve pull requests. With the setting off, the crew still pushes the branch, and its comment links to GitHub's form for opening the pull request.

A pull request opened with the Actions token behaves differently from an ordinary one. Its workflow run waits as "Action required", with no jobs, until someone approves it. The crew's stacked pull request consequently shows no checks until a person approves that run, pushes to the pull request, or closes and reopens it.

The branch is not a place for lasting work. Each run rewrites `review-crew/pr-N`, so your own changes belong elsewhere. The pull request may also be closed by the crew: when a later push offers its fixes as suggested changes, or when no fix remains, the crew closes its own stacked pull request with a comment that says why. A suggestion that is already on the pull request is not posted a second time.

The crew does not review these pull requests of its own. They are skipped unless they go into the default branch.